A wedding planning app lets couples discuss venues with `claude-opus-5-6`. Its developer is drafting a filter that would stop the model from opening web addresses that nobody ever supplied.

The web fetch tool in the Claude Messages API already has this check. For security reasons it validates every URL and fetches only those that have previously appeared in the conversation context. Three sources count by default:

* URLs in user messages, such as a venue link that the couple pastes in
* URLs in client-side tool results, meaning output from tools that the app runs itself
* URLs from previous web search or web fetch results

An address with no such origin comes back as the `url_not_in_prior_context` error. One gap deserves attention: client-side tool results count by default even when they echo text that Claude produced. The optional `url_sources` parameter can narrow or turn off the sources.